Tidy folders matter to the developer of a podcast show-notes generator on the Claude API. His company's cloud account has a bucket that Anthropic writes to, and he has drafted a script that renames its objects by date, removes the unreadable ones and adds a README.

He shouldn't run it. The bucket is customer-owned storage for Enterprise Frontier Safeguards (EFS), which is in beta, and exactly one change is allowed: writing his team's response files, and only if the bucket receives Safety Cases, which Anthropic sends for people at his organization to review. Nothing else gets written there, so the README is out. The remaining contents stay as they are, which rules out renaming and removal.

The unreadable objects are expected. Sealed Safety Data is prompts, responses and model reasoning encrypted in Anthropic's format, and his team can't read it even in its own bucket.